"Building AI agents for the enterprise," the Anthropic guide announced on April 30, 2026, covers how to bring agentic AI capabilities to every team in an organization using Claude Cowork. The approach it describes does not require a custom build for each team. Among the guide's contents is a deployment framework for rolling out Claude Cowork, and that framework spans six months.